**Which commerce agent safeguards hold on every runtime**

Five protections stay in force whichever way a Claude commerce agent is run, whether on the Messages API, the Agent SDK or Managed Agents: fencing, provenance gates, caps, memory validation and the merchant approval gate. They are placed inside the tool call. Analysis budgets and memory extraction differ, being features of a runtime. Anyone deploying should also know that the example apps lack authentication and that the MCP servers are bound to loopback. The rule-by-rule list, with modules, paths and a deployment's first additions, is `docs/safety.md` in Anthropic's commerce-agents repository.